**Proposing an automation without going through engineering**

An employee who wanted a task automated with Claude did not have to route the idea through the engineering team. A dedicated process let anyone propose it, an org-wide skills guideline set the bar for quality, and all existing skills were open for any colleague to read. "We've made all of them open," said the company's CTO, Ben Vincent. The proposal route was called "suggest a skill," and Anthropic's case study describes it as part of the Claude Cowork rollout at the media agency Brainlabs.